"Where do the credentials go?" asks a new hire at a concert-ticketing company, who is writing Argo CD manifests so that Claude Enterprise can query a seating-chart MCP server. Her first draft lists them beside everything else the Application manages.

For an MCP tunnel, two Secrets stay outside the Application's manifests, for separate reasons.

The setup token's Secret, `tunnel-setup`, is a matter of timing. The setup component uses that token to add a certificate authority (CA) through the tunnel certificate API, which is in beta, and it runs before Argo CD applies the manifests. The Secret is created beforehand with `kubectl`.

With the **Your own CA** option, `tunnel-ca` stays out so that an Argo CD prune can't remove it. It is also created directly:

```bash
kubectl -n mcp-tunnel create secret generic tunnel-ca \
  --from-file=ca.crt --from-file=ca.key
```